Knowing whose account an agent used is hard when tokens are passed around call by call from a homegrown secret store. Claude Managed Agents (beta) removes the need for both the store and the repeated token transmission. Credentials for third-party services are registered one time, and session creation refers to them only by ID, which keeps the link between the agent's work and the end user intact. The primitives that provide this are called vaults and credentials.